`/install-github-app`, the `/mcp` settings list, and the `/mcp` authentication actions were refused inside a Claude Code background session as of v2.1.208, with a message naming the alternative. Version 2.1.213 later allowed them while a terminal is attached. In v2.1.208 only, the `/model` picker was refused in the same way, and typing `/model <name>` switched just that session instead of also saving your default model. Background sessions run without a terminal attached and are managed in agent view, a research-preview feature.